**My understanding is that the corporate-legal plugin treats sell-side M&A as different work, rather than a mirror image of buy-side. Have I got that right?**

You have. The cold-start-interview skill in the corporate-legal plugin of Anthropic's claude-for-legal repository states that "Sell-side posture is not buy-side reversed." As the skill describes it, counsel on the sell-side is anticipating the buyer's findings and managing the outward flow of information, rather than reviewing inbound documents. The point appears among the failure modes that Claude is told to avoid during setup, and the instruction is to flag the distinction if sell-side is active.